**Which tokens an MCP progress notification may reference**

Progress notifications, sent by a Model Context Protocol (MCP) server with the method `notifications/progress`, identify their request through a progress token. Specification version 2026-07-28 limits which tokens they can carry. A notification MUST only reference a token that was provided in an active request and that is associated with an in-progress operation. Both conditions apply, so a token that no client request supplied cannot be used.